Reviewing a pull request for a concert-ticketing chatbot, an engineer spots that the Amazon Bedrock model ID now begins with `global`. The chatbot's requests have always stayed within one geography, and the team wants to know whether the upgrade to Claude Sonnet 5.6 alters that.

It does with this ID. In `global.anthropic.claude-sonnet-5-6`, the ID for the `bedrock-runtime` endpoint, the `global` prefix lets AWS route requests worldwide. Keeping requests inside one geography requires that geography's prefix in the model ID.

Pasting the old prefix onto the new model name is not a safe shortcut, because Claude Sonnet 5.6 might not take that prefix. The engineer holds the pull request and checks which prefixes Claude Sonnet 5.6 accepts on Amazon Bedrock. That check comes before the switch, and it tells the team whether single-geography routing remains possible.